Having attached S3 permissions to a new IAM role, Dmitri, a DevOps contractor, still has to say who may use that role. He wants it usable by Zoom, and only for his client's Zoom account.

For Cross Account Access in Zoom Video SDK's Bring Your Own Storage (BYOS), which saves cloud recordings directly to S3, the Zoom plugin for Claude supplies a trust relationship. It lets Zoom's ARN, as the AWS principal, perform `sts:AssumeRole`, under a `StringEquals` condition that `sts:ExternalId` equals the customer's Zoom account ID. The plugin says this External ID prevents the confused deputy problem.

```json
{
  "Version": "2012-10-17",
  "Statement": [
    {
      "Effect": "Allow",
      "Principal": {
        "AWS": "Zoom_ARN"
      },
      "Action": "sts:AssumeRole",
      "Condition": {
        "StringEquals": {
          "sts:ExternalId": "YOUR_ZOOM_ACCOUNT_ID"
        }
      }
    }
  ]
}
```